**`audio-statistic-data-change` (Zoom Video SDK for Web)**

`audio-statistic-data-change` is the Zoom Video SDK for Web event for audio statistics. Its payload provides two fields, `data` and `type`. The `data` object includes `bitrate`, `avg_loss` and `jitter`, where `avg_loss` is the packet loss figure. The event-handling guide in the Zoom plugin for Claude logs the three values and relabels `avg_loss` as `packetLoss`:

```javascript
client.on('audio-statistic-data-change', (payload) => {
  const { data, type } = payload;
  console.log('Audio stats:', {
    bitrate: data.bitrate,
    packetLoss: data.avg_loss,
    jitter: data.jitter,
  });
});
```